Scheduled session listing backs up webhooks in Claude Managed Agents (beta). You can miss a webhook delivery, so webhooks alone are not sufficient for monitoring. List your sessions on a schedule and check the idle ones. If you use async tools, extend the check to sessions in the `running` state, and look there for tool calls that wait for your answer.